**`RequestOptions` getter names in Java SDK v3**

`RequestOptions` exposes five renamed getters in v3 of the Anthropic Java SDK. Each returns an `Optional`, where v2 returned the value itself or `null`.

| v2 | v3 |
| --- | --- |
| `getResponseValidation()` | `responseValidation()` |
| `getTimeout()` | `timeout()` |
| `getFollowRedirects()` | `followRedirects()` |
| `getFallbackState()` | `fallbackState()` |
| `getOpenTelemetry()` | `openTelemetry()` |

`FoundryBackend` has one getter with the same treatment, as `getResource()` became `resource()`:

```java
Optional<String> resource = backend.resource();
```